**Can big type bleed off the edge or overlap the graphics in a canvas-design piece?**

No. The canvas-design skill from Anthropic sets layout rules that hold regardless of text scale: nothing falls off the page and nothing overlaps. Every element has to sit inside the canvas boundaries with proper margins. Claude is also instructed to check carefully that all text, graphics and visual elements have breathing room and clear separation from each other. The skill describes this as "non-negotiable for professional execution," so large, aggressive type is allowed only when it fits cleanly on the canvas.